**Does the Limble connector need write permission for breakdown diagnosis?**

No. The breakdown-diagnosis skill in Anthropic's Claude for Manufacturing plugin is designed for read-only access to a CMMS, the maintenance system that holds assets, maintenance history and preventive maintenance plans. The skill does not assume that a CMMS connector has write scope, so it treats write access as an upgrade rather than an assumption. Limble is the skill's worked example of such a connector, and the skill notes that Limble's write scope is not confirmed in Limble's public setup guide.